The rounds limit for MCP elicitation caps the back-and-forth inside one tool call in a Claude chat conversation. Elicitation lets a remote MCP server request input from the person, and a round is one `input_required` result plus the call that answers it. On specification version 2026-07-28, a server should use at most nine rounds in a single tool call. Going past nine puts the whole call at risk, because it can fail.